Every few days, a novelist named Oskar copies a hand-written recap into a fresh chat because he fears his long brainstorming thread will run out of room. On a paid Claude plan (Pro, Max, Ultra, Team or Enterprise), automatic context management does that work for him. The context window is the token limit on what Claude holds in a conversation. As a conversation approaches that limit, Claude summarizes earlier messages to make room for new content, which lets conversations continue indefinitely in most cases. Oskar has one thing to set up: code execution must be enabled, or automatic context management will not work. It is not a guarantee, either. In rare edge cases, such as a very large first message or a system error, he may still run into context window limits.